**What Claude Code checkpoints cannot capture**

Checkpoints in Claude Code are snapshots of the files Claude edits, and they stop at file changes. Actions that affect remote systems, such as databases, APIs and deployments, can't be checkpointed, so rewinding does not reverse them. You control those actions through permissions instead: your permission mode, which sets what Claude can do without asking you, and your permission rules.